The model picker in the Claude apps and Claude Code stays on the less capable model for the rest of the conversation after an automatic switch away from Claude Opus 5.6, Opus 5.5, or Opus 5. A user can pick the original Opus model again at any time. If the request that caused the switch is still part of the conversation, though, the same safeguards may make Claude fall back once more. Editing the previous message before retrying often helps.